**One of my Claude memory notes now has a "History" heading with old lines under it. I didn't put it there. What happened?**

That comes from Claude's background review of your memory. On Pro, Max, and Ultra plans, Claude reviews your saved memory from time to time and does three things: it links related notes, merges duplicates, and moves outdated lines under a History heading in the same note. The lines you found are ones it treated as outdated.

The review reorganizes what is already saved and doesn't add new facts. You can look through and edit your memory any time in Settings. If you pause or reset memory, the background review stops.